**Q: A customer sent one email with attachments for several different parts. I'd log each part as its own inquiry. Does Claude for Manufacturing do the same?**

No. The customer-inquiry-intake skill in the Claude for Manufacturing plugin treats a request for quotation (RFQ) with multiple attachments as one inquiry with several line items, never as several inquiries. Each part becomes a line item inside the single inquiry.

The skill's reason is commercial. Splitting the package into separate inquiries loses the fact that the customer is asking for the parts together, and the skill says that this is often the whole commercial point. Differences between the parts, such as separate delivery dates, are held on the individual lines.